Fallback credit is a beta feature of the Claude API's Messages API that makes it cheaper to retry a refused request on a different model. When the first model refuses, the response can carry a token. A retry that includes this token is billed as though the conversation had been running on the fallback model all along. The same token can also allow the second model to complete an answer that the first model left partial. Both requests need the `fallback-credit-2026-07-01` beta.